The export question closes the portfolio-rebalance-review skill in Anthropic's Claude for Financial Advisors plugin. Claude asks whether the advisor wants the draft rebalance plan exported to Excel and/or the rationale memo converted to Word/PDF. On an analysis-only pass, which wrote neither, the offer is the drift analysis converted to Word/PDF. None of these formats is created unless the advisor asks. Before generating an export, Claude is told to confirm what it should cover, this review only or everything in the session, asking once and only where there is real ambiguity.